"Meeting Details with Event Subscription" is a use-case guide in the partner-built Zoom plugin for Claude, kept in the anthropics/knowledge-work-plugins GitHub repository at `skills/general/use-cases/meeting-details-with-events.md` inside the plugin directory. It describes what it calls a common integration pattern with two halves. An application first gets meeting information through the Zoom REST API. It then receives real-time updates through webhooks, the event notifications Zoom sends to the app's endpoint, when a meeting starts or ends or when participants join or leave.